`ant auth logout --all` removes every profile and credential held by `ant`, Anthropic's CLI for the Claude API. After a privileged login, such as one for the `org:admin` scope, it stops the privileged profile from staying active. Use it for that only if there is no other profile to activate, and run it in this form:

```sh
env -u ANTHROPIC_BASE_URL ant auth logout --all
```